**Q: My assumption is that a question reads word for word the same on the student sheet and in the teacher guide. Is that how `k12-check-for-understanding` works?**

Yes. Anthropic's `k12-check-for-understanding` skill tells Claude to keep each prompt in the student file identical to the one in the teacher file. The teacher file repeats the student file's markup for the item number, prompt, figure and choices verbatim, and then adds its own answer and interpretation material below.

The skill has a second rule for prompts that come with a figure. Where the answer turns on a property that only the figure shows, the prompt has to name that property. Since the text is shared, that wording appears in both files.